**Q: Called `$.ui.place` in my Claude Code mod. Where does the text go?**

Not in that call. Showing a row, which is a line your mod adds to the terminal transcript, takes two steps. First, call `$.ui.place` with an `id`. Second, draw the row in a `ui.render` hook at the `Placed` render site. A render site is a place where a mod can draw, and Claude Code fires `ui.render` each time it's about to draw one.

```javascript
// Step 1, inside a hook such as command.run
await $.ui.place({ id: 'build-status' })

// Step 2
on('ui.render', { component: 'Placed' }, async ($, e, next) => {
  if (e.props.plugin !== $.plugin.name || e.props.id !== 'build-status') return next(e)
  const { Text } = $.ui.resolve(e)
  return Text({ children: ['Build: passing'] })
})
```

`$.ui.place` requires Claude Code v2.1.314 or later.